An open source program manager is less interested in wire formats than in how a project runs itself. Reading about the Model Context Protocol (MCP), he finds a community process he thinks could be written down more clearly, and he asks who looks after such things.

That responsibility belongs to the MCP Governance working group. The group refines, documents, and stewards MCP governance processes and community values. Its lead is Sarah Novotny, and its Discord channel is `#governance-wg`. MCP working groups each run under a charter that sets scope, leads, and operations, and Governance is the one whose focus is the project's processes and values. His suggestion about clearer documentation of a process therefore fits this group's subject.